# Memo to a new teammate: before you add an advisor fallback

You proposed swapping in another advisor model whenever ours returns an error. Our agent runs `claude-sonnet-5` as executor on the Claude Messages API and consults `claude-opus-5-6` through the beta advisor tool (`advisor_20260301`, header `advisor-tool-2026-03-01`). Here is what to weigh.

First, an advisor error leaves nothing to rescue. It arrives inside the `advisor_tool_result` block, the executor reads it and keeps working without further advice, and the request does not fail. A fallback would restore guidance, not availability.

Second, read the code before reacting. There are seven: `max_uses_exceeded`, `too_many_requests`, `overloaded`, `prompt_too_long`, `execution_time_exceeded`, `model_not_found` and `unavailable`, the last covering any other failure. `max_uses_exceeded` only says that our own per-turn cap was spent. `too_many_requests` says the advisor was rate-limited, in the per-model bucket it shares with direct calls to that model. An HTTP 429 is a separate case: the executor was rate-limited and the whole request failed, so the advisor is not the cause.

Third, the swap has a cost in conversations with thinking blocks. A new `model` value is an edit to `tools`, as is a change to `max_uses`, `max_tokens` or `caching`, or removing the tool. The edit invalidates earlier thinking blocks, and the request can get a 400 error if the executor model runs the prefix check. To proceed, set `thinking.block_binding.prefix_mismatch_behavior` to `"drop_block"` from that request onward, with the `thinking-binding-controls-2026-08-01` beta header. The API then drops those thinking blocks.

Finally, the replacement must form a valid pair with the executor, and your code should handle both plaintext and encrypted results.